**Q: I assumed the Mercury plugin for Claude only has lookup tools for transactions. Is there nothing for changing one?**

That assumption is mistaken. Alongside `listTransactions` and `getTransactionById`, the plugin includes a third transaction tool, `updateTransaction`. Organizing and categorizing transactions is one of the plugin's stated purposes.

On the account side, the Mercury plugin has four tools: `getAccounts`, `getAccount`, `getAccountStatements` and `getCashflowSummary`. All of these work through the Mercury account that you connect to Claude. The plugin's listing in the Claude marketplace notes that AI-generated responses and suggested actions may vary and are not guaranteed, and it asks users to review outputs before taking action.